When an option vanishes from a trade study memo without explanation, reviewers are invited to reopen a question that the analysis has already settled. The remedy is to write down why each losing option lost, clearly enough that someone scanning the memo need not work it out again from the scoring table. Both the warning and the remedy are positions of the trade-study-report skill, which ships in the Claude for Manufacturing plugin.